The k12-check-for-understanding skill (Anthropic's anthropics/k12-teacher-skills repository) tells Claude what to do after its two verification gates run. Claude fixes what the gates found, rewrites the student handout and teacher guide in place in `$OUTPUT_DIR`, and re-runs the gates on anything changed, because a repaired stem (question text) can break a distractor that was fine before. An item that still fails is replaced rather than patched again. Rewriting in place means the fixed version is the first one the teacher sees.